The `docker-compose.yml` (version '3.8') of the Zoom plugin's S2S (Server-to-Server) OAuth with Redis example, in anthropics/knowledge-work-plugins, defines two services. `redis` runs `redis:7-alpine` on port 6379. `app` is built from `.`, listens on port 8080, depends on `redis`, takes three Zoom credentials from the environment and sets `REDIS_URL=redis://redis:6379`.

```yaml
version: '3.8'
services:
  redis:
    image: redis:7-alpine
    ports:
      - "6379:6379"
  
  app:
    build: .
    ports:
      - "8080:8080"
    environment:
      - ZOOM_ACCOUNT_ID=${ZOOM_ACCOUNT_ID}
      - ZOOM_CLIENT_ID=${ZOOM_CLIENT_ID}
      - ZOOM_CLIENT_SECRET=${ZOOM_CLIENT_SECRET}
      - REDIS_URL=redis://redis:6379
    depends_on:
      - redis
```